**Textbook passage: why dynamic workflows and self-hosting complicate thread control in Claude Managed Agents**

The basic rules for stopping and retiring threads in a Managed Agents (beta) multiagent session follow from thread state. A thread is one agent's isolated event stream. Sending `user.interrupt` to a child thread blocked on `requires_action` (waiting on a tool call) closes its pending calls with error results. Sending it to a thread idle with `end_turn` or `budget_reached` changes nothing, and naming a terminated thread yields a 400. Archiving is possible once a thread is idle. Two configurations add exceptions.

**Dynamic workflows.** This setting lets the agent start workflow runs, suited to work with many pieces, and a run has its own threads. Those threads depart from the basics in three ways. Their response to an interrupt is set by the dynamic-workflow interrupt rules, so the `requires_action` behavior above cannot be assumed for them. An interrupt whose `session_thread_id` is the primary thread handles open runs and their threads exactly as an interrupt with the field omitted would, so addressing the primary is no way to spare them. Finally, idleness is not sufficient for archiving: as long as the run is open, its threads cannot be archived, whereas any other thread can be once it is idle.

**Self-hosted environments.** Here a worker claims work items for the session. When a worker fails the item it claimed, a memory-store mount error being one cause, the session is left `idle`. Code that skips interrupts for idle sessions, on the theory that they are no-ops, overlooks the recovery path. In this state `user.interrupt` puts the work back in the queue, and the next worker claim tries it again.